Finding relevant information in a large legal matter is the need that one LawY feature addresses. Document content can be searched both by keyword and by meaning, because it is indexed for each, and the stated benefit is more efficient work across large matters. That claim comes from the Claude marketplace listing for LawY, the plugin for working with legal matters and documents from within Claude.